**Which setting to reach for first when responses are slow or expensive**

A task on Claude Fable 5.1 may take longer or cost more than it warrants, or a team may simply not know how hard the model should work. The procedure is empirical. Establish a baseline at the default, `high`. Then try the cheaper side with `low` and `medium` and the upper side with `xhigh` and `max`, scoring each against evals drawn from the actual workload. The setting being swept is effort, the primary control over the intelligence, latency, and cost tradeoff on this model.